**Q: I've used JA4 matching for bot detection for years. Any reason not to pin the value I see on Anthropic's tool calls and treat it as their signature?**

Don't pin it. JA3 and JA4 are TLS fingerprints, and a software update on Anthropic's side can change the fingerprint of its requests at any time. A rule built on today's value could stop matching.

The source address is the more stable signal: Anthropic's fixed outbound ranges, `160.79.104.0/21` and `153.61.208.0/20`, don't change without notice, though some traffic uses other addresses. That signal has a limit. All Anthropic customers share those ranges, so a match shows that the request came through Anthropic but not which customer sent it. Your server needs further access control beyond the IP check.